Chat support runs in one workspace and nightly report writing in another at a property-management software company, both inside one Claude Platform organization. An engineer plans to register each workspace with Anthropic as if it were a customer.

That is the wrong unit. A user profile stands for an end customer, here a landlord business, and shouldn't be created for a workspace. It belongs to the whole organization, so the same `uprof_` ID works on requests through any of the organization's workspaces. One landlord's chat requests and its report requests both carry that one ID.

There is an exception: a workspace that has a different user profile attached. The ID doesn't work on requests through that workspace, and the company can't replace or remove the attachment.